Picking the right account for an agent's token takes an extra value once a customer may hold more than one account with you. Assign every account its own identifier (`acme-prod`, for instance) and have the customer set it for their Claude Managed Agents workload authorization grants, the beta JWTs available by request. The token you issue is for the named account, after you confirm that the customer behind `iss` owns it. The value is `aud_tenant`, and a server relying on it refuses grants where it's missing.